**Sparing people from typing quotes**

People running a prompt from an MCP server in Claude Code must put quotes around a value with a space, and if they forget, words can be dropped silently. The prompt's author can design this problem away. Ask for a date in the form `2027-03-01` instead of a phrase like `next Monday`, and ask for a multi-word value as `design-review`, linked by a hyphen. The rule for choosing MCP prompt arguments is to pick ones whose values contain no spaces.